**Cowork sessions and the skills they load**

Cowork sessions take their skills, the reusable instruction sets Claude can apply, from your claude.ai account. Interactive and scheduled Cowork sessions both load the skills enabled for that account, and the sync happens at session start. They don't read `~/.claude/skills/` on your machine, the folder for personal Claude Code skills. To manage the skills enabled for your account, go to claude.ai/customize/skills/yours.